**Q: Our orchestrator is written in Go. How do I pull work items from a Managed Agents self-hosted queue and loop over them?**

Construct a poller with `environments.NewWorkPoller` from the Go SDK, passing a context, the client and an `environments.WorkPollerOptions` value. Its fields are `EnvironmentID`, `EnvironmentKey`, `BlockMs`, `ReclaimOlderThanMs`, `Drain` and `AutoStop`. This example uses non-blocking polls and stops on an empty queue:

```go
poller := environments.NewWorkPoller(ctx, client, environments.WorkPollerOptions{
	EnvironmentID:      environmentID,
	EnvironmentKey:     environmentKey,
	BlockMs:            param.Null[int64](),
	ReclaimOlderThanMs: param.NewOpt[int64](2000),
	Drain:              true,
	AutoStop:           param.NewOpt(false),
})
```

Iteration uses three methods: `poller.Next()` advances, `poller.Current()` returns the claimed Claude Managed Agents work item, and `poller.Err()` reports an error. `AutoStop: param.NewOpt(false)` fits an orchestrator whose launched containers make the stop call themselves.